Even a Claude organization that can't add anything to a Claude Tag Bundle can generally still read the Bundle and delete its credentials or domain entries through the Claude Tag API (beta, Claude Enterprise organizations only), since the restrictions on changes don't cover those requests. One setup can still see failures there: a delete may return `403`, and any request at all may return a `403` that carries no `error_code`. That setup is the use of a customer-managed encryption key, or CMEK.